**Is it true that Pulpit AI didn't need much prompt work to get Claude running?**

That matches what its CTO said. Andy Waters of Pulpit AI, a tool that turns sermons into content for pastors, described the experience in Anthropic's customer case study: "Integrating Claude into our platform was quick, required minimal prompt engineering and had high-quality outputs." Prompt engineering here means the work of writing and tuning the instructions given to the model. The case study itself calls the integration process smooth and efficient.